A solar installer's quoting agent on claude-opus-5-6 works in several steps: it records a house, sizes a system and drafts a price. The house record holds a list of roof faces, each with its own measurements, and one bad value spoils every later step. The developer is deciding whether ordinary tool definitions are enough.

This project matches all four situations that call for strict tool use on the Claude API instead of a non-strict definition. The tool is complex, with nested properties. The function calls need to be type-safe. The parameters need validating. And the whole thing is an agentic workflow, where reliability depends on guaranteed schema conformance.

Adding `"strict": true` to each tool definition makes the inputs follow the JSON Schema in `input_schema`. The guarantee applies when the stop reason is `tool_use`, and schemas must stay within the supported JSON Schema subset.